**Set Up Slack Channel for Claude Tag**

Set Up Slack Channel is one of the Claude API's beta Organization endpoints. It sets a Slack channel up for Claude Tag and returns the channel with its identifier.

```
POST /v1/organizations/claude_tag/slack_channels
```

The request can be repeated. If the channel is already set up, whether in claude.ai, by Claude's first use in it, or by an earlier request, the endpoint returns the existing channel.